A script for a bakery chain's ordering assistant gives the agent a first task and fires a follow-up question right away. It often exits without the follow-up's answer.

This is a timing issue with Claude Managed Agents sessions. The script's Python loop over the session's event stream quits when a turn ends:

```python
for event in stream:
    if event.type == "session.status_idle":
        if event.stop_reason.type != "requires_action":
            break
```

When the first turn is still in progress as the stream opens, the end of that turn can trigger the `break` before the reply to the new message comes in.

The fix is to send the follow-up only once the session is idle. On a self-hosted server, the developer can check the status in the server's browser console or with `ant beta:sessions connect <session_id>`, and then open the stream and send the message.